Which URL does my cluster use as its token issuer? Anyone setting up Workload Identity Federation (WIF) between Kubernetes and the Claude API has to answer this, and the cluster can report it. Running the command below prints the OIDC issuer URL:

```bash
kubectl get --raw /.well-known/openid-configuration | jq -r .issuer
```

What the command reads is the cluster's discovery document, from which `jq` picks out the `issuer` value.